Halfway through a chat, Priya's homework-help app learns that the student needs arithmetic, and she wants Claude to get a calculator at that point in the conversation. The Anthropic Ruby SDK supports this with the `inline-tools-2026-09-15` beta: a `tool_addition` block in a `role: :system` message defines a tool by value. Here `GetWeather` and `Calculator` are her own `Anthropic::BaseTool` subclasses.

```ruby
message = client.beta.messages.create(
  model: "claude-sonnet-5-6",
  max_tokens: 1024,
  betas: ["inline-tools-2026-09-15"],
  tools: [GetWeather.new],
  messages: [
    {role: :user, content: "What's 15 * 7?"},
    {role: :system, content: [{type: :tool_addition, tool: {type: :tool_definition, definition: Calculator.new}}]}
  ]
)
```

The `definition` accepts the same forms as an entry of `tools:`, it is sent as the same tool definition, and the tool's `tool_use` blocks get `parsed` the same way. One limit matters if Priya uses the SDK's tool runner, the helper that loops over tool calls: it calls only the tools passed in `tools:`, so it will not call a calculator defined this way.